While tidying config files for a legal-drafting plugin, an engineer bumps the date in a beta string to the current month, assuming that newer is better. Every request to `claude-fable-5-2` now fails with a 400.

The string controls server-side refusal fallbacks on the Claude API, where the `fallbacks` parameter re-runs a declined request on another model. Only two beta values are valid, and which ones work depends on the parameter's form:

| Form | Accepted beta |
|---|---|
| Array, such as `fallbacks: [{ model: "claude-opus-4-8" }]` | `server-side-fallback-2026-06-01` or `server-side-fallback-2026-07-01` |
| Scalar, `fallbacks: "default"` | `server-side-fallback-2026-07-01` |

Any other `server-side-fallback-*` value returns a 400, which explains the failure. In the TypeScript SDK, restore `betas: ["server-side-fallback-2026-07-01"]` on the `client.beta.messages.create` call. That value works with both forms, so the plugin can later move from the array to `"default"` without touching the beta string.